**Bringing new GitHub changes into a Claude project**

A repository often keeps changing after you add it to a Claude project, for example when a teammate updates files that you selected for the project knowledge. To have Claude work from the newest version, fetch those changes by clicking "Sync now". Every file and folder you had already chosen from the GitHub repository gets refreshed by that click.